**A timestamp in the system prompt breaks the second attempt**

An IT help desk bot on claude-opus-5-5 stamps the current time into its system prompt on every call. After a refusal, it retries on another model with the token from `stop_details.fallback_credit_token`, and the token check fails.

The new timestamp is the cause. Under fallback credit (beta), ten fields have to be identical on the refused request and the retry:

- `system`, `messages`, `tools`, `tool_choice`
- `thinking`, `cache_control`, `output_config`
- `mcp_servers`, `context_management`, `container`

Narrow exceptions exist for `thinking`, `output_config.effort` and `output_config.task_budget`, but none for `system`. The fix is to save the refused request and reuse its values instead of rebuilding them.

The saved copy doesn't need to be byte-exact. The Claude API parses both requests before comparing them, so the bot's JSON library can sort keys or re-indent the body freely.